# Troubleshooting a first Managed Agents session in TypeScript

These entries cover Claude Managed Agents used through the beta methods of the Anthropic TypeScript SDK. They refer to this session call, where `agent` and `environment` are objects returned by earlier create calls:

```typescript
const session = await client.beta.sessions.create({
  agent: { type: "agent", id: agent.id, version: agent.version },
  environment_id: environment.id,
  async_tools: { type: "enabled" },
});
console.log(session.id, session.status);
```

**I have no value for `agent`.** Sessions require an existing agent, so begin with `client.beta.agents.create()`. After that, supply either the versioned object shown above or just `agent: agent.id`.

**The client has no credentials.** `new Anthropic()` looks for `ANTHROPIC_API_KEY`, `ANTHROPIC_AUTH_TOKEN`, or an `ant auth login` profile. Provide one of these for local development instead of writing a key into the code. Reserve `new Anthropic({ apiKey: "your-api-key" })` for the case where a specific key has to be injected.

**The trace link does not lead to my session.** The trace address has this form:

```typescript
`https://platform.claude.com/workspaces/default/agents/sessions/${session.id}`
```

The segment `default` names the Default workspace. If your API key belongs to another workspace, put that workspace's ID there.

**A tool call is paused.** Check whether the agent's toolset uses `permission_policy: { type: "auto" }`. That policy lets a call wait for approval, and your stream event loop is responsible for answering. For unattended runs, answer `deny`. Do not clear the pause by sending `allow` to everything; blanket approval of paused calls is never the right response.